An `mcp_toolset` accepts three optional objects and one optional array alongside its required `type` and `mcp_server_name`. It is the `tools` entry that configures a remote Model Context Protocol (MCP) server's tools in the Claude Messages API's beta MCP connector.

- `default_config` (object) supplies settings for every tool in the set.
- `configs` (object) holds overrides for individual tools, keyed by tool name.
- `cache_control` (object) configures a prompt caching breakpoint for the toolset.
- `tools` (array) is a pinned copy of the server's tool list, and it needs the `mcp-client-2026-09-15` or `mcp-client-2026-11-21` beta header.